`joinMeeting` and `startMeeting` are the two calls that the React Native Meeting Embed flow, part of the partner-built Zoom plugin for Claude, uses to enter a Zoom meeting from a React Native app. `joinMeeting` is for an attendee. `startMeeting` is for the host and uses a ZAK, one of the tokens whose backend handling the plugin assigns to its `zoom-oauth` skill. In the typical flow, either call comes after the app initializes the SDK with `initSDK`.